**Q: After changing MCP Inspector versions, mcpdo gives me `daemon_unverified`, and `mcpdo daemon stop` does nothing. A teammate got `daemon_version_mismatch` instead. What's the difference?**

Both errors can come from a background daemon (`mcpdod`) left running by another Inspector release, but the fixes differ.

Your teammate's daemon belongs to a different release and is refused with `daemon_version_mismatch`. The normal command ends it:

```sh
mcpdo daemon stop
```

A daemon from a release that predates the `hello` challenge, the check in which the daemon proves it holds the same token as the command, fails that check with `daemon_unverified`. `mcpdo daemon stop` cannot reach such a daemon, so end the process directly:

```sh
pkill mcpdod
```

On Windows, end it through Task Manager.